**Moving a managed device's configuration into the Admin Console**

To carry a managed device's Claude Desktop configuration into the Admin Console, third-party deployments could export it from Setup as of v4.23118.0, dated 2026-11-05. Values for header, token and API key settings came out masked, yet the person sharing the file was still told to review its URLs, arguments and text fields first. The option was labeled "JSON config (redacted)".